The example M&A diligence schema in the tabular-review skill (corporate-legal plugin, Anthropic's claude-for-legal repository) includes two `classify` columns, each returning one value from a fixed list. One covers change-of-control clauses and the other assignment restrictions:

```yaml
- id: change_of_control
  label: "Change of Control"
  type: classify
  options: [silent, consent_required, consent_not_unreasonably_withheld, automatic_termination, notice_only]
  prompt: "Does the agreement address a change of control of the target? What does it require?"
- id: assignment
  label: "Assignment Restrictions"
  type: classify
  options: [silent, consent_required, consent_not_unreasonably_withheld, freely_assignable, assignable_to_affiliates]
  prompt: "Can the target assign this agreement? What restrictions apply?"
```

Each of the two lists holds five options.